**Shrinking an oversized value is the wrong fix**

It can seem helpful to trim a huge `scroll_amount` or `repeat`, shorten a `wait` of several minutes, or nudge an off-screenshot point to the nearest edge. A driver for Claude's beta computer toolset (Python and TypeScript SDKs), meaning your class that operates the desktop, should do none of these. It should reject the call, so that Claude sees why and can send a corrected one. Rejection means raising `ToolError`, or throwing it in TypeScript:

```typescript
import { ToolError } from "@anthropic-ai/sdk/helpers/beta/toolsets";

function checkPoint([x, y]: number[], width: number, height: number): void {
  if (x < 0 || x >= width || y < 0 || y >= height) {
    throw new ToolError(`[${x}, ${y}] is outside the ${width}x${height} screenshot`);
  }
}
```